Property listings at a rental agency are written by a Java service that was set up for Google's managed Claude offering. The agency now wants the Google Cloud offering that Anthropic manages, and the developer expects the existing `VertexBackend` class and variables to carry over.

Claude Models on Google Cloud (Anthropic managed) has a different class and artifact in the Anthropic Java SDK: `GoogleCloudBackend`, from the `com.anthropic:anthropic-java-google-cloud` dependency. This backend is in beta. It is installed alongside `anthropic-java` and created with `GoogleCloudBackend.builder()` or `GoogleCloudBackend.fromEnv()`.

The environment variables differ too. `GoogleCloudBackend.fromEnv()` reads `ANTHROPIC_GOOGLE_CLOUD_WORKSPACE_ID`, `ANTHROPIC_GOOGLE_CLOUD_PROJECT`, and Google Application Default Credentials.

```java
AnthropicClient client = AnthropicOkHttpClient.builder()
    .backend(GoogleCloudBackend.fromEnv())
    .build();
```

`VertexBackend`, with `CLOUD_ML_REGION` and `ANTHROPIC_VERTEX_PROJECT_ID`, belongs to the Google managed offering.